A support manager keeps a shared spreadsheet in which agents are supposed to note every edit to the team's reply-drafting skills. People forget, and the sheet is weeks out of date.

A script that reads the Claude API's compliance activity feed can fill it in. Each `claude_skill_version_created` activity records that a new version of a skill was created.

```
GET /v1/compliance/activities?activity_types[]=claude_skill_version_created
```

The record carries `skill_version`, the number of the new version, and `scope`, which is "organization", "personal" or "unspecified". The fields `skill_id`, `skill_name` and `owner_user_id` are optional and may be null, so the script should allow empty cells for them. One exception needs handling: when a skill works as a plugin, the feed records `claude_plugin_version_created` in place of this activity, and the script should request that type as well.